Tired of pushing a configuration file to two hundred laptops, Owen, a device administrator at an e-commerce company, plans to delete it everywhere on Monday and rebuild the rules centrally during the week.

The Enterprise Admin Console can replace those Claude Code managed settings, whether they live in `managed-settings.json`, an MDM profile, or a registry policy, but his order is backwards. Owen first goes through the settings and puts each one where the console keeps it. He removes them from the computers later, after he turns on sign-in from Claude Code. Console settings apply only while a developer is signed in to the organization.

One check belongs in the move: the fields on the **Desktop 3P** pages also apply to Claude Desktop, so each value must work there too. An organization whose computers have no Claude Code managed settings skips this work.